**`display` and `block_binding`: which thinking types take them**

`display` and `block_binding` are optional fields of the Claude Messages API `thinking` object, and they pair only with the types `"adaptive"` and `"enabled"`. `display` sets which text the thinking blocks hold, and a request that combines it with `"disabled"` or `"between_tools"` gets a 400 error. `block_binding` is part of preserved thinking and needs the `thinking-binding-controls-2026-08-01` beta. A valid pairing looks like this:

```json
"thinking": {"type": "adaptive", "display": "summarized"}
```